Before opening a pull request that adds an entry to anthropics/claude-code-playground on GitHub, a contributor has a list of checks to complete, and this applies to every entry. An item that cannot be answered with a clear yes means the contributor should stop and ask. A shortened form of the checks appears in the pull request template, but the complete list lives in the pre-flight checklist, the file `_template/PREFLIGHT.md`.